The deployment template for a crop-yield advisory tool has one required field left blank: the secret for a job that pulls the organization's event history. The tool runs on Claude Models on Google Cloud (Anthropic managed), and the developer copied the template from a friend's project, which filled that field with an `sk-ant-admin01-...` string.

That field has no role in this deployment. The job uses the Compliance API, and on Claude Models on Google Cloud (Anthropic managed) its calls authenticate with the platform's own credentials. Claude Platform on AWS follows the same rule. The two key types used elsewhere, the Compliance Access Key (`sk-ant-api01-...`) and the Admin API key (`sk-ant-admin01-...`), aren't how calls are authenticated on either platform. The developer drops the key field and configures the job to use the platform's credentials.